The supplier-caused flag contract in Anthropic's claude-for-manufacturing plugin splits Chain 5's metric, time from escape to alternate-source RFQ (request for quotation) issued, into an investigation segment and a handoff segment on purpose. Its reasoning is that "One blended figure would hide which half moved." As an illustration, if the plugin cuts the handoff from two weeks to two days, that change has to show up while the investigation still takes a week.